An online bookstore runs all of its services on Kubernetes, including a private MCP server that searches its stock. The platform engineer wants a Claude Managed Agents session to reach that server and has begun hand-writing manifests for the connecting software.

Anthropic provides a Helm chart for this. It installs the tunnel stack, the software that runs inside a private network and dials in with a tunnel token, on a Kubernetes cluster. The stack is part of MCP tunnels on Claude Platform, a research preview feature with access by request.

An admin creates the tunnel in the Claude Console, but no traffic flows until the stack is running and dialed in. The Helm deployment supports two flows. With programmatic access, which is recommended, the stack fetches the token and registers a CA certificate automatically. In the manual flow, the engineer supplies the token and server certificate as secrets.